Limits on what an agent may use are declared when the agent itself is defined in Claude Managed Agents (beta header `managed-agents-2026-04-01`). A restriction such as disabling `bash` goes in the `tools` field, which sits at the top level of the JSON body beside `name` and `model`, with no wrapper object around them. The endpoint that accepts this body is `POST https://api.anthropic.com/v1/agents`. One exception exists: the `agent_with_overrides` form of `agent` lets an individual session replace the agent's `tools`, and the change applies to that session alone.